Getting meeting notes, transcripts, summaries and action items directly into Claude is the job of a Claude marketplace listing titled "Read AI – AI Meeting Notes, Transcripts & Summaries". The product behind that title is Read AI, which the listing describes in two ways: as an AI meeting notetaker and as a meeting intelligence platform.